**Q: I read that open calls may continue at the session budget cap. So an MCP Task that's already in flight will always be left to finish?**

Not always. An MCP Task is an MCP tool call that the MCP server runs as a longer-lived job, and it has its own rule at the cap in Claude Managed Agents (beta, async tools). If the only calls running on a thread are MCP Tasks when the session is at its budget cap, the server cancels those tasks and ends the scripts that made them. It also closes the open calls of those scripts, and that includes calls still waiting on you, such as one you haven't answered yet. This is an exception to the general rule that open scripts and calls can continue.